**Q: Our team works with Claude through a cloud platform, and we use the Claude Console alongside it. Since the Console is involved, will the credits from our Team plan pay for that traffic?**

They won't. The API credits included with Claude Max, Ultra, and Team plans aren't available on any cloud platform, and using the Claude Console with that platform doesn't change this.

The credits can be spent only on the Claude Platform, where four products draw on them: the Claude API, Claude Managed Agents, the Claude Agent SDK, and the playground in the Claude Console. Besides cloud platforms, two other things fall outside their coverage: Claude Code and extra usage in the Claude apps.